**I keep getting dropped into repositories I've never seen, and it takes ages to work out what depends on what. Does Qodo have anything for that?**

Qodo Aware is the Qodo product aimed at that situation. According to Anthropic's customer story on Qodo, Qodo Aware uses Claude to help teams navigate unfamiliar codebases by explaining complex dependencies, so that developers can contribute immediately. It is one of four products through which Qodo deploys Claude across the development lifecycle. The other three are Qodo Gen (an IDE extension), Qodo Merge (pull request review) and Qodo Command (a CLI agent).